Skill and plugin security scanning in Claude Enterprise checks each new version of a plugin synced from a repository. If the new version fails, members keep the previous version, as long as the plugin says it's still available. Otherwise they don't have the plugin until a version passes, ends in a warning, or is allowed past the scan.